# grade_syntax

`grade_syntax(output, test_case)` is the Python function that selects a syntax validator in code-based grading, the technique for checking code generated through the Claude API. It reads `test_case["format"]`, calls `validate_json` when the value is `"json"`, and calls `validate_python` when it is `"python"`. Any other value falls back to `validate_regex`. Each validator returns 10 for valid syntax or 0 for invalid syntax.

```python
def grade_syntax(output, test_case):
    if test_case["format"] == "json":
        return validate_json(output)
    if test_case["format"] == "python":
        return validate_python(output)
    return validate_regex(output)
```